Whether a call can be scheduled, and whether it must be created beforehand, separates Zoom's two SDKs. Meetings that are created via API first, joined by an existing meeting ID from that API and open to scheduling belong to the Meeting SDK. Ad-hoc sessions with no pre-creation and no scheduling, which begin when the first participant joins with a developer-defined topic string, belong to the Video SDK. This comparison comes from `build-zoom-video-sdk-app`, a skill in the Zoom plugin in anthropics/knowledge-work-plugins.